A call succeeds after the model ID changes, yet the model now thinks where it previously didn't. This happens when Messages API code moves to Claude Sonnet 5.6 from Claude Haiku 4.5, Claude Sonnet 4, Claude Sonnet 4.5 or Claude Sonnet 4.6 and never set a thinking option. Those four models leave thinking off in that case, while Claude Sonnet 5.6 turns it on and accepts the request without complaint. The cause is the missing `thinking` field.